A sandbox for Claude's computer use tool needs a screen to capture and a consistent interface to click on. The first need is met by rendering the desktop on a virtual X11 display server, Xvfb, whose output becomes the screenshots Claude receives and where its mouse and keyboard actions take effect. The second is met by a lightweight Linux UI that pairs a window manager, Mutter, with a panel, Tint2. In the list of environment parts, these are called the virtual display and the desktop environment.